**`workspace_ids[]` with an ID from outside the organization**

`workspace_ids[]`, the workspace filter of the Claude API's List Telemetry Destinations endpoint (`GET /v1/organizations/telemetry_destinations`), produces matches only for IDs of the organization's own workspaces. An ID that isn't one of them matches no destination. The rule has no exception for destinations whose `workspaces.type` is `all`: even these do not match such an ID.